**Q: To click a button with Claude's computer toolset, the right sequence is to move the mouse there first and then click, isn't it?**

No. The `mouse_move` action in the Claude Messages API computer toolset moves the cursor to a specified (x, y) pixel coordinate, but its description limits when it should be used: "Use this ONLY to hover without clicking; otherwise use a click action directly."

Click actions such as `left_click` can act at a specified coordinate themselves, so a separate move step isn't needed. `mouse_move` is for hovering. Its input type, `ComputerMouseMoveInput`, takes a two-number `coordinate` measured in pixels from the left and top edges:

```json
{ "coordinate": [640, 200] }
```